A time that arrives without an offset counts as bad input in the sample shop from Anthropic's claude-cookbooks repository, where all times have to be timezone-aware and in UTC. A second requirement concerns lists: someone paging through one must see each order exactly once, with none skipped and none repeated. The sample is tinyshop, and its `RULES.md` states both rules.